**What gives away a fake table on a slide?**

The PowerPoint XML Reference in the Pitch Agent's pitch-deck skill (anthropics/financial-services) names four failure indicators, each meaning that text was created in place of a table object:

- `|` characters are visible between values.
- Columns misalign when content length varies.
- Tab characters (`\t`) are used for spacing.
- Multiple text boxes are arranged to look like a table.

A line reading `Grand View Research | 22.1` on a slide would show the first indicator. The reference directs table creation to the python-pptx library, which handles cell structure and relationships automatically.